The closing-checklist skill's gate in Anthropic's claude-for-legal corporate-legal plugin tells non-lawyers where to find an attorney, solicitor, barrister or other authorised legal professional. It directs them to their professional regulator for a referral service: the state bar in the US, the SRA or Bar Standards Board in England & Wales, the Law Society in Scotland, Northern Ireland, Ireland, Canada or Australia, or their jurisdiction's equivalent.